A clinic administrator sees that a note records the patient's BMI, a reviewed medication list and tobacco status. He expects codes reporting those quality items and asks why a coding aid would leave them out.

Anthropic's procedure-coding skill, from the anthropics/healthcare repository, tells Claude not to output quality-reporting G-codes (the G8-/G9- range) or non-covered-item codes. These codes report participation in a quality program or a coverage determination. Whether they belong on the claim depends on the practice's program enrollment and on the payer, and the clinical documentation does not settle either question.

The skill adds that a data point appearing in the note is not by itself a reason to report the matching quality code, and it gives his three items as examples: BMI in vitals, medication list reviewed, and tobacco status in social history. The answer for his clinic lies in its enrollment and its payer.